Every request from a new real-estate chatbot comes back as a 400. The developer had marked each entry in `tools` with `defer_loading: true`, intending to hold all of them back until a conversation called for one.

The Claude API expects at least one non-deferred tool in the `tools` array, and a tool search tool counts as one. When every tool is deferred, the request is a 400 unless two conditions both hold: it sends the beta header `inline-tools-2026-09-15`, and `messages` holds a `tool_addition` block, the block that adds a tool mid-conversation. That exception has a price, because the first tool defined by value (with its full definition inside a message) then costs one full cache miss.

The direct fix is to keep one tool non-deferred in `tools` from the first request, either a commonly used one such as the listing search or a tool search tool.